After you point an agent at Claude Opus 5.6, the API may turn down one of its Model Context Protocol (MCP) servers. The remedy is a different name for that server. It applies to Messages API code that previously ran on Claude Sonnet 5, Claude Sonnet 5.5, or Claude Opus 4.1, 4.5, 4.6, 4.7, 4.8, 5, or 5.5. Teams leaving those same models have a beta step as well when they use the MCP connector: pinning MCP tool lists.